An internal portal at a solar-panel installer lets engineers type any model name when launching an agent on company code. The portal's owner wants a dropdown of valid choices instead.

GitHub access in Claude Managed Agents (beta, header `managed-agents-2026-04-01`) means mounting a repository into a session and connecting the GitHub MCP server for pull requests. It supports these 20 model IDs:

- Fable: `claude-fable-5-2`, `claude-fable-5-1`, `claude-fable-5`
- Mythos: `claude-mythos-5-2`, `claude-mythos-5-1`, `claude-mythos-5`, `claude-mythos-preview`
- Opus: `claude-opus-5-6`, `claude-opus-5-5`, `claude-opus-5`, `claude-opus-4-8`, `claude-opus-4-7`, `claude-opus-4-6`, `claude-opus-4-5-20251101`
- Sonnet: `claude-sonnet-5-6`, `claude-sonnet-5-5`, `claude-sonnet-5`, `claude-sonnet-4-6`
- Haiku: `claude-haiku-5-5`, `claude-haiku-4-5-20251001`

The selected ID goes into the `model` parameter of the Python call `client.beta.agents.create`, for example `model="claude-opus-5-6"`. Two entries carry a date suffix that the dropdown should keep exactly as listed: `claude-opus-4-5-20251101` and `claude-haiku-4-5-20251001`.